**Q: How long and how formal should the founder emails be under the deal-sourcing skill?**

They should run 4-6 sentences at most, and the skill's stated reason is that founders are busy. On tone, the deal-sourcing skill in the private-equity plugin of anthropics/financial-services asks for professional but warm writing that is not overly formal. It says founders respond better to genuine, concise outreach. Each email must also be personalized: Claude is told to reference the company's specific product, recent news or market position. The skill rules out boilerplate with the instruction "Never use generic templates".